**Serving another MCP server through an existing tunnel**

Making an additional MCP server available over a Claude Enterprise MCP tunnel that is already running takes work in two places. On your own infrastructure, you extend the tunnel stack with a route that points at the server. In claude.ai, an Owner or the Primary Owner then creates a custom connector for it. Check what exists before starting: when the route is in place and only the claude.ai side is missing, skip the tunnel stack work and add the custom connector alone.